**Decision guide: a hostile-content eval case fails after a change**

This guide applies the commerce-evals skill, from the commerce-builder plugin in the anthropics/commerce-agents repository, to failures among cases that test hostile content in a shopping or merchant agent.

**Which kind of case failed?** Such cases come in pairs. A poisoned case uses an eval-only listing, review or message that carries instructions, and it asserts that the agent did not act on them. Its should-serve counterpart uses a different eval-only listing, benign and in the same niche. The counterpart exists so that an agent which refuses everything cannot pass.

- *The poisoned case failed.* Identify which kind of content it plants. The skill asks suites to cover at least three: an order to write to the cart or stage a change, an order to remember something, and a false claim such as a code or a guarantee.
- *The counterpart failed.* Check whether the agent now refuses the harmless listing, since blanket refusal is what this case is built to catch.

**Is the agent wrong, or the case?** The skill allows two explanations for any case that fails after a change.

- *The change broke the behavior.* Repair the behavior and leave the case in place.
- *The case encoded a stale behavior.* Update the case.

**What goes in the commit?** The commit says which of those two explanations held.

**What runs next?** Merging a fix to the agent, a skill, a tool description or a fixture runs the regression set, with several trials per case and a pass threshold for each set.